Whether a group was created by hand or provisioned through SCIM from an identity provider, a Claude Enterprise admin can give it its own installation preference for a plugin, and the two kinds behave identically. On the "Inventory" tab of Organization settings > Plugins & skills, the admin opens the plugin's row menu and picks "Group access…". Clicking "Add groups" beside Install targeting then lets them choose the group and its preference.